Carrying the Community label does not lower the bar for an MCP server listed in the Claude connector directory. Anthropic holds Community servers, approved by default after an automatic scan, and Verified servers, whose tools reviewers have functionally tested, to one set of requirements. Rules such as separating read tools from write tools and avoiding prompt-injection patterns in tool descriptions apply to both. That shared set is the review criteria in the connector pre-submission checklist.